**The server certificate check for MCP tunnels**

The server certificate check is a pre-deployment test for Claude Enterprise MCP tunnels that use your own certificates. Run it on each server certificate that you issue, before the certificate is deployed. It's needed because the tunnel's proxy can't detect a certificate that the tunnel doesn't trust. With such a certificate in place, the tunnel stack appears healthy even though each request fails.